Being unusable in a message and being deleted for certain are two separate matters for files stored with the Claude Files API. After a file expires, a Claude message that references it fails, but the expiry does not serve as a guarantee of deletion. PHP developers who set `expiresInSeconds` in the Anthropic PHP SDK and intend to rely on it for data handling should start with `https://platform.claude.com/docs/en/build-with-claude/files.md`, under the heading File expiration.